**Compliance Access Key: where it is created and how it is sent**

Compliance Access Keys are created in claude.ai, or at admin.claude.com if the parent organization is enrolled in Centralized Management. No other key type works on the Claude Compliance API's directory and settings endpoints. A request carries the key in `x-api-key`, alongside the version header:

```bash
curl --fail-with-body -sS \
  "https://api.anthropic.com/v1/compliance/organizations" \
  -H "x-api-key: $ANTHROPIC_COMPLIANCE_ACCESS_KEY" \
  -H "anthropic-version: 2026-10-21"
```